Specifications for Claude Opus 5.5 (`claude-opus-5-5`) at its release on September 22, 2026:

- Intended work: long-running agentic coding and knowledge work
- Context window: 1M tokens
- Maximum output: 128k tokens
- Thinking: adaptive thinking, always on

The model was offered on the Claude API, Claude in Amazon Bedrock, Claude Platform on AWS, Claude Models on Google Cloud (Google managed), and Claude in Microsoft Foundry.